Elena, a researcher maintaining analysis scripts, is about to start her first Claude Code session in the Claude desktop app. She hesitates because she thinks that whichever Claude model she begins with will be locked in, and she isn't sure where the choice is made.

The choice is made in the model picker, located toward the right end of the row under the prompt box in the **Code** tab. Elena selects a model there after choosing her environment and project folder. The selection is not permanent: she can go back to the same picker later and switch to a different model. Working in the Code tab requires a Pro, Max, Ultra, Team, or Enterprise subscription.